**Misleading numbers in stock planning: safeguards in the inventory-planner skill**

Inventory arithmetic is simple, yet the inputs can mislead. The inventory-planner skill in Anthropic's Small Business plugin gives Claude several rules aimed at specific errors.

The first concerns stale counts. Along with each item's SKU, name, units sold by date, unit cost, unit price, vendor and lead time (asked for once if missing, then remembered), the skill needs current stock on hand. Claude is to say which date that count reflects, because two weeks of staleness becomes two weeks of error in the stockout date.

A single sales average can also hide what is going on. The skill therefore computes units per day over both 7 days, to catch current behavior, and 28 days, as a stable baseline. An item running at triple its 28-day rate this week may be trending or may have had one bulk order, and the two situations need different handling.

Baselines are cleaned of identifiable one-offs: a lone wholesale order, a returned batch, or a period with nothing on the shelf. The skill states that "A period of zero sales because there was no stock is not zero demand," and warns that confusing the two keeps an item under-ordered forever.

For zero-velocity items, those with no units sold in 28 days, days of cover is never computed, since nothing is running out and any result is an error or nonsense. Such items are reported as slow movers, except that one inside a season the owner has named goes on a dated watch list instead of the clear-out list.

Finally, no reorder is sized without subtracting inbound stock, because ordering a slow item twice can leave years of supply. Quantities are rounded to the vendor's pack size with the direction stated, and each recommendation carries a dollar cost, as the owner is deciding about cash rather than units.